**What is the Trussi AI thing I keep seeing in the Claude marketplace?**

Trussi AI is a plugin listed in the Claude marketplace that connects a Trussi roofing CRM (customer relationship management system) to Claude. Once it is connected, a roofing team can work with its business records in plain language from the chat. Team members can find projects and customers, track the sales pipeline and schedules, pull dashboards and reports, and log updates without leaving the conversation. The listing describes its purpose as letting a team "run the business in plain language."